**Q: So here's my headache: the revenue figure in our Power BI report doesn't agree with the export from the system it came from, and the ROI number is being questioned too. Would anything in the Power BI Skills - Automations.app plugin help me line these up?**

That job matches `power-bi-metric-reconciliation`, one of the skills in the Power BI Skills - Automations.app plugin in the Claude marketplace. The listing says it is meant to "Reconcile Power BI cost, conversion, revenue, and ROI reports with source exports and a metric contract." Four kinds of report are named there: cost, conversion, revenue and ROI. They are reconciled against two references, the source exports and a metric contract. Both your revenue and ROI reports fall within that description.